Secure sandboxing, built-in tools and server-sent event streaming were offered together in one fully managed harness that Anthropic launched on April 8, 2026. It was meant for developers who wanted Claude to run as an autonomous agent. The release was a beta, so each endpoint called for the `managed-agents-2026-04-01` header. The product was Claude Managed Agents.